A runner started with a 1024-token output limit isn't stuck with it. Claude's beta SDK tool runner lets you change that limit while the loop is under way, and some SDKs also let you append messages, retry a turn or edit a tool result that hasn't been sent yet. Ruby raises the limit in place between turns:

```ruby
message = runner.next_message
runner.params.update(max_tokens: 2048)
runner.run_until_finished
```

The change is made by calling `update` on `runner.params`.